While recording test fixtures for a carpooling app, a QA engineer sees `has_more: true` in a saved Claude API list response and files it under "ID-style paging". The mock server built from that label then expects the wrong parameter.

`has_more` is a boolean that can appear under both of the API's cursor schemes. Message Batches, Models and several Admin API endpoints take `after_id` or `before_id` and return `has_more` with `first_id` and `last_id`. The other scheme, used by most Claude Managed Agents (beta) list endpoints, takes `page` and returns `next_page`, and some `page`-scheme endpoints include `has_more` alongside `next_page`.

Seeing the boolean therefore settles nothing about which parameter the next request should send. The engineer labels each fixture from the endpoint's reference page, which gives its exact pagination fields.